**Claude for Manufacturing reads standard cost straight out of Infor M3, correct?**

It does not. In the Infor M3 version of the plant profile's `### ERP scope` section, the Cost fields line records standard cost as not available from M3 and notes that it is on the gaps list, the plugin's list of things still missing. The same line takes last purchase price from purchase order lines. The sample in the `onboarding` skill's `erp-scope.md` reads:

```markdown
- **Cost fields:** standard cost - not available from M3 (on the gaps list) -
  last purchase price from purchase order lines
```

An M3 plant's profile therefore shows standard cost as an open gap and names purchase order lines as the place where last purchase price is found.